Three teams have sent a GC's deputy proposals for AI tools this week, and she cannot tell which ones need a full written review.

Step 0 of the `aia-generation` skill, in the ai-governance-legal plugin of Anthropic's anthropics/claude-for-legal repository, decides whether an AI impact assessment is needed. It checks the house trigger criteria in the team's practice profile, then five questions regardless:

- Does the AI make or materially influence a decision affecting a person (employment, credit, access, pricing, content moderation)?
- Does it process personal data about individuals?
- Is it customer-facing rather than purely internal?
- Does it use a third-party model where the company is the deployer?
- Is the use case in the elevated or high governance tier in the profile?

Only when none applies and the house trigger is unmet does the skill suggest skipping the full assessment.